**Q: Just added Regulatory Legal in Cowork. How does it learn what we care about? I don't want it reporting every minor notice.**

Use the plugin's `/cold-start-interview` skill. In the Regulatory Legal plugin for Claude Cowork, this interview does three setup jobs. It builds your watchlist, it indexes your policy library, and it learns your materiality threshold so that the monitor surfaces signal instead of noise.

The other skills in the plugin draw on that setup. `/reg-feed-watcher` filters its report of new regulatory items by your materiality threshold, and `/policy-diff` compares a specific regulatory change against the indexed policy library. The threshold is the setting that addresses your worry about minor notices.